**When a wallet's internal account ID is not found in a TRES Finance org**

Platform settings for one wallet are scoped by `internalAccountId`, an ID obtained from the wallet address through `internalAccount(identifier: "0x...")`. Should that ID not be found in the organization, the remedy is to check that the address is right and resolve it once more. The tres-settings-management skill of the TRES Finance plugin for Claude Code ties this situation to the error text "does not exist for organization".